`inferenceGatewayAutoModeServerChecks` (server-side Auto mode checks) in Claude Desktop on third-party (3P) places requirements on the LLM gateway in both directions. On requests, the gateway must forward the `anthropic-beta` value and `safeguards`, the session details used to check risky actions, unchanged. On responses, it must return `safeguard_results` and tool-use IDs unchanged. Without Anthropic's built-in check of risky actions, a dropped result can block safe actions. The key is deprecated in favor of **Allow Auto mode**.